**Questions and answers on the vendor-ai-review checklist**

*What is vendor-ai-review?*
It is a skill in the ai-governance-legal plugin of Anthropic's claude-for-legal GitHub repository. It instructs Claude to review a vendor's AI terms on behalf of the customer.

*How many terms does it cover?*
Thirteen, in every vendor AI agreement. They are training on our data, confidentiality of inputs, data residency, term and termination, model changes, output ownership/IP, liability for outputs, incident notification, human review rights, audit/auditability, use restrictions, subprocessors/model providers and stacked-vendor accountability.

*Why read the vendor's definitions closely?*
Use restrictions say what the customer may not do, and the skill wants them matched against the customer's real plans for the tool. A definitional term such as "automated decision-making" could catch an intended use.

*What does the review ask about things going wrong?*
It asks how and when the customer is notified if the AI system fails, is compromised or produces systematic errors affecting the customer. It also asks whether the customer can require human review of outputs in specific cases, and whether an AI decision can be appealed or disputed.

*What falls under audit?*
The question is whether any audit rights exist. SOC 2, third-party audits and bias testing results are the items named.

*What if another company supplies the model?*
Under subprocessors/model providers, Claude is to check whether the vendor uses sub-vendors for the model, whether they are disclosed and whose terms govern.

*Does the review consider where data goes and when it is deleted?*
Yes. Data residency covers the place of processing and the destination for inference. Term and termination covers the fate of customer data once the agreement ends, including deletion timelines.